"My data is ready, but which model do I start from, and what settings do I use?" A solo developer building a recipe assistant is stuck on those two questions, and he also wants to follow training once it begins.

The fine-tuning features of the Adaption plugin for Claude, listed in the Claude marketplace, address all three needs. He can browse the available base models, which are the models that fine-tuning starts from. He can get recommended hyperparameters, the settings for a training run, for his dataset. He can then launch AutoScientist training runs and monitor their progress.

All of this happens in a conversation with Claude connected to his Adaption account. One example request is "Start fine-tuning on my adapted dataset and pick a suitable base model". Training spends credits, and its estimate mode lets Claude show the cost first.